A link can reach an agent in several ways: a person pastes it into a message, a web search returns it, or one of the team's own tools hands it back. Tomás, a platform engineer at a logistics firm, wants to decide for each route whether such links may be opened.

The Anthropic Terraform provider handles this in the `anthropic_beta_agent` resource, which defines a Claude Managed Agents agent. The block `tools.agent_toolset_20260401.configs.web_fetch.url_sources` sets which sources contribute URLs that the web_fetch tool may fetch. It has three optional attributes:

- `client_tool_results` covers the results of custom tools.
- `server_tool_results` covers the results of the web_search and web_fetch tools.
- `user_input` covers URLs in the text of user messages.

Each of the three defaults to "all", so Tomás only has to set the routes he wants to narrow. Omitting `url_sources` altogether allows every source.